The supplier-caused flag contract is the only cross-area handoff in Anthropic's claude-for-manufacturing plugin, and for that reason its schema is spelled out explicitly. The contract describes itself as the plugin's cross-area proof point: a quality finding that automatically starts a sourcing action. According to the contract, this essentially never happens today, since quality and purchasing sit in different systems and different departments.